After a `tool_removal` block takes effect, the tool is withdrawn but its definition remains in the conversation history. Under the Claude API beta `inline-tools-2026-09-15`, the block names the tool by reference and goes in an appended `role: "system"` message. A replaced definition lingers in the same way. This matters for tools with a dated `type` that requires a beta header: every later request of the conversation must still send that header, whether or not the tool is currently available.